**Q: If I add a Claude Code plugin marketplace with `--sparse`, do the git submodules that my plugins use still come along?**

They don't. When you add a marketplace with `--sparse`, Claude Code checks out only the directories you named and fetches no submodule. The same applies when the marketplace source, the object that says where Claude Code fetches the marketplace file, sets `sparsePaths`.

This behavior isn't tied to the selective fetching in v2.1.295 and later, where a normal clone fetches only the submodules that hold plugin files. Versions before v2.1.295, which otherwise fetch every submodule including nested ones, also skip them on a sparse checkout. If a plugin's files live in a submodule, a sparse checkout leaves those files unfetched.